**I tested an edited history on Claude Opus 5.5 and got the 400, so now I know what happens. Can I skip handling the silent case?**

Keep both paths. Claude Opus 5.5 is marked "Possible 400 error": a request whose thinking blocks fail the prefix check (because `system`, `tools`, or earlier messages changed) is either rejected or accepted with no error. You can check which case a given request gets, but code that isn't append-only and leaves the beta setting `prefix_mismatch_behavior` unset must still do two things: catch the 400 error, and watch for failing thinking that reached Claude without any error. To avoid maintaining both, either make the integration append-only or set `prefix_mismatch_behavior` on every request.